`AuthResult` is the type that reports authentication results in the Zoom Meeting SDK for Linux; `GetAuthResult()` on `IAuthService` returns it. The Linux reference in the partner-built Zoom plugin (`anthropics/knowledge-work-plugins`) describes four of its values, covering success, empty credentials, a bad JWT token and a timeout:

```
AUTHRET_SUCCESS            Authentication successful
AUTHRET_KEYORSECRETEMPTY   Key or secret empty
AUTHRET_JWTTOKENWRONG      JWT token invalid
AUTHRET_OVERTIME           Operation timed out
```